# Glossary: terms for sorting content with Claude structured outputs

**Structured outputs.** A stable Claude Platform feature in which the developer attaches a JSON schema to a request and Claude's response follows it. It suits any program that has to act on a label, such as code that treats a customer's feedback differently depending on its category.

**Classification attribute.** One property assigned to a piece of content. A request is not limited to a single attribute: a feedback classifier can receive a category, a confidence score, tags and a sentiment together in one schema-matching JSON response.

**`client.messages.parse()`.** The Python SDK method for a structured outputs request whose schema is written with Pydantic. It takes `model`, `max_tokens`, `messages` and `output_format`.

**`output_format`.** The argument of that Python method that receives the Pydantic class itself. For a class named `Classification`, the argument reads `output_format=Classification`.

**`parsed_output`.** The attribute of the Python response object that holds the result, read as `response.parsed_output`.

**Strict tool use.** The mode switched on by setting `strict: true` on tools. It runs through the same grammar pipeline as structured outputs.

**Qualified ZDR eligibility.** The zero data retention (ZDR) status of structured outputs. Under it, neither prompts nor Claude's outputs are stored. The JSON schema is the one item that is cached, and the cache lasts up to 24 hours counted from the schema's last use. Restrictions apply to Covered Models. Strict tool use falls under these same terms, including the schema cache and the Covered Models restrictions, because the two features share a pipeline.